**I assumed dynamic workflows would be a boolean like `workflows: true` at the top of my agent definition. Is that the shape Claude Managed Agents expects?**

No. `workflows` is an object, and it is nested inside the agent's `multiagent` setting, whose type is `multiagent_20261001`:

```json
{
  "multiagent": {
    "type": "multiagent_20261001",
    "workflows": {"type": "enabled"}
  }
}
```

That block enables dynamic workflows, in which the agent runs many agents in phases as a background workflow run. The second piece of setup is written in prose: a line in the agent's system prompt says when to start a run. If the agent already exists, apply both changes with `POST /v1/agents/{id}` instead of creating a new agent. For an agent managed with `ant apply`, edit its file and re-run.